**The "Calculating Sample Size" message**

"Calculating Sample Size" is the heading of a notice that the clinical-trial-protocol skill in Anthropic's anthropics/healthcare repository instructs Claude to show before it runs `scripts/sample_size_calculator.py`. The notice says that a statistical power calculation is running with the user's parameters and asks the user to wait. It lists four things that the run will do:

```
• Calculate the required sample size per arm
• Adjust for expected dropout rate
• Generate detailed assumptions for the statistical section
• Save results to waypoints/02_sample_size_calculation.json
```